**Request interception in a Python browser toolset driver**

The browser toolset in Anthropic's Python SDK (beta) lets Claude, on supported models such as `claude-opus-5-5`, operate a web browser through a driver class that you supply. A URL policy, passed as `url_policy`, is a function the SDK runs before `navigate`, and the URL in that call is all it examines. Once an allowed page loads, a clicked link, a submitted form, a redirect, or an embedded image or script can contact a host that the policy would have rejected. Network egress rules are the means of blocking those hosts.

A driver whose automation library supports interception can add a check in its request hook, the function the library calls before each request goes out. The hook should reuse the policy's own test, so that one set of rules serves both places. This example test is not production grade:

```python
import re
from urllib.parse import urlsplit

ALLOWED_HOSTS = ("example.com", "iana.org")
SCHEME_PREFIX = re.compile(r"[a-z][a-z0-9+.-]*:", re.IGNORECASE)


def is_allowed(url: str) -> bool:
    if url.lower() == "about:blank":
        return True
    with_scheme = url if SCHEME_PREFIX.match(url) else f"https://{url}"
    try:
        parts = urlsplit(with_scheme.replace("\\", "/"))
    except ValueError:
        return False
    host = parts.hostname or ""
    listed = any(host == name or host.endswith(f".{name}") for name in ALLOWED_HOSTS)
    return parts.scheme in ("http", "https") and listed


class MyBrowser(BetaAbstractBrowserToolset20260801):
    ...

    # Registered with context.route("**/*", self._guard)
    def _guard(self, route):
        if not is_allowed(route.request.url):
            return route.abort("blockedbyclient")
        route.continue_()
```

Here `context` is a Playwright browser context. Refused requests are aborted with `"blockedbyclient"`, and the rest proceed through `route.continue_()`.

Three kinds of traffic never reach a hook like `_guard`: WebSocket handshakes, service-worker requests, and redirect hops. Service workers should be blocked outright. Handshakes and redirect hops need a different hook, one that does see them.